**Retrieving projects from the closed standalone Claude Design**

The standalone version of Claude Design closed on December 14, 2026. Enterprise members on custom roles who need to move or download projects from it need a role that grants the capability named "Claude Design [standalone]." The similar names are easy to confuse. Someone who wants to create designs in conversations or the Artifacts tab gains nothing from the standalone capability, since that access comes from the separate Design capability under Artifacts.